**Turn 1 of my Claude message thread succeeds and turn 2 returns 400. Both come from one shared kwargs dict with the same system prompt, so nothing changed. Why?**

The shared dict is the cause. On a message thread (beta on the Claude API), `system` and `tools` are create-only fields. A continue request that contains either one gets a 400 error, whether or not the value matches the original. Setting the key to `null` fails as well, so remove the keys entirely from continue requests. The thread already keeps the values from the create request.

Any `cache_control` breakpoints that you place on `system` or `tools` also belong on the create request alone. With the SDK thread helper you wouldn't hit this, since it leaves both fields out of continue requests automatically.